**Reading the Claude Console while you turn on EFS**

Turning on Enterprise Frontier Safeguards (EFS), a beta feature of Claude Platform, brings up several controls and messages. This reference explains what four of them mean.

**An Ineligible badge on the card.** The Console may mark a workspace's **Enterprise Frontier Safeguards** card **Ineligible**. Open the badge's tooltip, which gives the reason and tells you what to do about it.

**A bucket selector during workspace creation.** You can create a workspace with EFS already active from the Workspaces page by selecting **Enterprise Frontier Safeguards**, your storage, and your key if you use one. The selector labeled **Sealed Safety Data storage** can't be skipped: without a bucket there, the Console is unable to create the workspace. The label refers to the encrypted prompts, responses, and model reasoning that Anthropic sends to that bucket.

**A required checkbox about protected health information.** Only some organizations with EFS access see this. It appears when two arrangements with Anthropic are both in place, namely Legacy Zero Data Retention (ZDR) and a Business Associate Agreement (BAA). Those organizations see it again for each workspace where they enable EFS. Protected health information must not be sent to an EFS workspace.

**Anthropic Human Review switched off after saving.** This is expected. EFS always runs with Anthropic Human Review off, and saving makes the Console turn it off for that workspace. From then on your organization is responsible for reviewing whatever Safety Cases Anthropic sends, so settle which team members handle that review.